A Java developer runs a streaming support chat for a bike retailer. Each backup model in his list has its own `output_config`, yet streamed retries behave as though those settings were never written.

He is using `BetaRefusalFallbackInterceptor`, the Java form of the Claude SDKs' client-side refusal fallback middleware (beta). It retries a refused request using entries from a fallback list, and each entry holds fields to apply to the retry. How much of an entry counts on a streaming request depends on the SDK. Python, Go and PHP apply every field. Java, TypeScript, C# and Ruby apply only `model` and `speed`.

His `output_config` on the entry is therefore not applied to streamed retries. The middleware doesn't adjust settings for the fallback model, so the remaining settings on his original request need to be ones that each listed model supports.